Marta is prototyping a tutoring agent for a language school and wants to run `terraform plan` from her laptop. Her habit from other tools is to create a secret key first and export it in her shell.

For the Anthropic Terraform provider (`anthropics/anthropic`, in beta) on the Claude API, the preferred credential at a terminal is a sign-in through the `ant` command-line tool:

```bash
ant auth login
terraform plan
```

A plain login like this acts in one workspace, which is what Claude Managed Agents resources such as `anthropic_beta_agent` need. When the school later automates its deploys, the pipeline should use a Workload Identity Federation profile. An API key comes last in the order of preference: Marta should reach for one only if neither the login nor a federation profile works.